An engineering director is deciding whether a freelance designer may connect an AI assistant to the company's project tracker. Her question is simple: would the assistant be able to view or edit more than the designer himself can? The tracker is Shortcut, and the assistant is Claude with the Shortcut plugin from the Claude marketplace.

The plugin's listing answers this directly: "Claude works with your own Shortcut account and permissions, so it sees and changes only what you can." Because Claude acts through the designer's account, its reach is the same as his. A story he can't see stays out of Claude's view, and anything he isn't permitted to change, Claude can't change for him. The director can therefore judge Claude's access by looking at the permissions on the designer's Shortcut account.